A JWT signature was the only mandatory token in the earlier join sequence for Zoom Meeting SDK bots described by the bot-authentication reference of the partner-built Zoom plugin (anthropics/knowledge-work-plugins). The bot created it with role 0, meaning participant. If the meeting was limited to authenticated users, the bot could also obtain a ZAK (Zoom Access Key) token:

```javascript
let zakToken = null;
if (meetingRequiresAuth) {
  zakToken = await getZAKToken(accessToken);
}
```

The final step was `ZoomMtg.join`, where `zak` is an optional field. The reference labels this sequence the pre-February 2026 bot join flow.